**The ClickFunnels connector for Claude: an overview**

ClickFunnels is one of the services with a connector in the Claude marketplace. A connector of this kind links Claude to an account on the outside service, and the ClickFunnels one lets a user view, create and update funnels, contacts, courses and store data by talking to Claude in ordinary conversation.

The marketplace listing gives concrete examples of what a user can ask for. Claude can look up contacts, review store orders, check how a funnel is performing, update the content of a course, manage form submissions and draft email campaigns. The listing presents these as examples and says that the connector reaches every major area of ClickFunnels. Nine areas are named: funnels, contacts, courses, emails, store, forms, blogs, sites and workflows.

The design behind these requests is called discovery-based. Before it acts, Claude explores what is available in a category. Only after that exploration does it read, create or update records on the user's behalf. A request about course content, for example, begins with Claude finding out what the relevant category offers and then moves on to the change itself. The order of the two steps, exploring first and acting second, is what the term "discovery-based" describes.